The example text in Section 10.1.8 of the NIH/FDA clinical trial protocol template, part of the clinical-trial-protocol skill in Anthropic's healthcare repository, is offered as a guide to customize. It has each clinical site perform internal quality management of study conduct, data and biological specimen collection, documentation and completion, described in an individualized quality management plan. Quality control (QC) procedures begin with the data entry system, and data QC checks are run on the database. Any missing data or data anomalies are communicated to the site or sites for clarification or resolution.